A hobbyist named Raj made a chat bot that answers gardening questions with help from the internet. Since he let Claude look things up, his bot sometimes shows only the opening of a reply. His code prints the first piece of the response and ignores the rest.

The response shape explains it. When Claude uses the web search tool in the Messages API, its answer can arrive in several text blocks, with the searches in between. The first block may be just one part of what Claude wrote.

Raj should go through the response's content, pick out every text block, and join them to get the whole answer. Along the way he will meet other blocks: each search adds a `web_search_tool_result` block holding that search's results. Those are where he can read each result's `title` and `url`.